**The "connect URL" pattern in MCP**

A connect URL is a page on a Model Context Protocol (MCP) server, such as `https://mcp.example.com/connect?...`, that serves as the target of a URL mode elicitation (a request that the user open an external URL). It replaces the third-party authorization endpoint as the link given to the user. The page first ensures that its visitor is the user for whom the elicitation was generated. Then it can send the user to the third-party authorization server at `https://example.com/authorize?...` for a normal OAuth flow. MCP version 2026-07-28 offers this as a common, non-normative example for web-accessible servers performing a third-party authorization code flow.